`Anthropic.MessageParam[]` is the type for a conversation history in the Claude TypeScript SDK. Each entry has a `role` and a `content`, and the array is passed as `messages` to `client.messages.create`. The example sends two earlier turns along with a new question to `claude-opus-5-6`.

```typescript
const messages: Anthropic.MessageParam[] = [
  { role: "user", content: "My name is Alice." },
  { role: "assistant", content: "Hello Alice! Nice to meet you." },
  { role: "user", content: "What's my name?" },
];

const response = await client.messages.create({
  model: "claude-opus-5-6",
  max_tokens: 16000,
  messages: messages,
});
```